**Design note: How usage limits are layered on the Claude Ultra plan**

Usage on the Claude Ultra plan, Anthropic's paid plan for individual consumers, is governed by several limits that work independently of one another.

*Weekly limits.* Ultra includes 10 times the Claude Pro plan's usage every week. A weekly usage limit applies across all models, and a separate weekly limit applies to Fable. These weekly limits hold for verified accounts as well.

*The five-hour limit and verification.* A verified account is one that Anthropic has checked automatically to help prevent fraud and abuse. Verified Ultra accounts have no five-hour limit, so a subscriber can spend the weekly allowance at whatever pace suits the work. Until an account is verified, a temporary limit applies to it.

*Discretionary limits.* To manage capacity and keep access fair for all users, Anthropic may restrict usage in further ways at its discretion. Examples include weekly and monthly caps and limits on model and feature usage. Anthropic does not guarantee uninterrupted service on Ultra.

*Limit resets.* A subscriber who has a limit reset can use it to return weekly usage limits to full.

In practice, a verified subscriber planning a heavy week has the weekly limits to budget against rather than a five-hour window, and should allow for the possibility that additional limits apply.